**Q: I'm a tenant admin setting Connectors for the first time in Claude for Government, and the Config page wants me to decide whether organizations can set their own value. I don't remember Connectors having that option. Is it new?**

Your memory is right: **Connectors** didn't offer that choice before Claude for Government release 2026.10.14.1. That release changed the tenant Config page to make a tenant admin choose whether organizations may set their own value the first time the admin sets any of three settings: **Telemetry endpoint**, **Telemetry headers** or **Connectors**. Decide in advance whether organizations in your tenant should be able to use their own values, because the page requires an answer at that first setup.